**Q: How do I switch on the Claude Managed Agents feature where the agent writes a program that fans out to lots of agents? Python SDK.**

That feature is dynamic workflows. Set the agent's `multiagent` field to the `multiagent_20261001` type with `workflows` enabled:

```python
multiagent={"type": "multiagent_20261001", "workflows": {"type": "enabled"}}
```

Pass that argument to `client.beta.agents.create`. Workflows already default to enabled on this type, but write the member out explicitly anyway. Add a line to the `system` prompt that says when to start a run, since the agent makes that decision.

The type needs the `managed-agents-2026-04-01` beta header, which the SDK sets automatically on `client.beta.agents.*` calls, and the Python SDK has types for it from 1.13.0. Amazon Bedrock takes only the older `coordinator` type, which can't start workflow runs.